Before upgrading from 0.16.0, the platform lead at a water utility draws the path from its outage-report agents to the model. Several boxes sit along it, each owned by a different team, and she needs a list of questions to send them.

For upgrades of self-hosted Claude Managed Agents from 0.16.0 or earlier, four network situations can make calls to the inference provider fail:

- A proxy adds `cache_control` to model calls. That behavior has to be turned off.
- A proxy filters requests to the Claude API. It must allow the `anthropic-beta` header and the `thinking.block_binding` field; otherwise, turn off earlier thinking.
- An `anthropic-messages` model gateway rejects streaming. Set `inference.gateway.streaming` to `false`.
- An `anthropic-messages` model gateway rejects web tools. Delete every `web_tools` setting. The server then refuses agents that name a web tool and leave it on, while other agents lose the tools without an error.